**Why the earliest held messages disappeared**

If messages from your other Claude Code sessions keep arriving while they're being withheld from Claude, the backlog doesn't grow without bound. Once more than 100 would be waiting, the oldest are the ones discarded. A session left on the `hold` value of `crossSessionInbound` can lose early messages this way before an `accept` releases the rest. The cause is Claude Code's 100-message cap on held cross-session messages.